**Q: Hi! Hobbyist here, making a little solar system web page with Claude. I'd love the planets to orbit and respond to clicks. Do I have to spell that out?**

Yes, put it in the prompt. With current Claude models, the recommendation is to ask explicitly for animations and interactive elements whenever you want them, and not leave them implied. Something like this names both features:

```text
Build a solar system web page. Animate the planets so they orbit the sun,
and make each planet clickable to show its name.
```

The same habit applies beyond motion and clicks: describe exactly what you want to see in the output. If you reuse a prompt written for an earlier Claude generation, check whether it names the features you care about.